**`BetaManagedAgentsToolUseLimitReachedErrorObject` (Managed Agents on Amazon Bedrock, beta)**

`BetaManagedAgentsToolUseLimitReachedErrorObject` can fill the `error` field of a `session.error` event returned by `GET /anthropic/v1/sessions/{session_id}/events`. It reports that a turn hit a tool-use limit, not that a request failed. Two limits exist. The first counts tool-use rounds, where a round is one model response that calls tools plus the running of those tools. The second counts back-to-back model responses that each ask for a single tool call and are cut off by the output or context limit before the call is complete; none of those calls runs. `message` names the limit that applied.